**Why requests wait during a provider outage**

If the first provider configured in a Claude apps gateway goes down, developers' requests can still be served by a backup, but each one waits first. The gateway sends every request that arrives at the failed destination to it anyway, and moves on once that attempt fails. The wait repeats per request for as long as the outage lasts. This is how failover works across multiple entries in the `upstreams` list of `gateway.yaml`.